# What the agent sees in a Zoom Cobrowse SDK session

The Zoom Cobrowse SDK synchronizes a customer's web page to an agent's view in real time, but the copy is not complete. The `zoom-cobrowse-sdk` skill, part of the partner-built Zoom plugin in anthropics/knowledge-work-plugins, lists known limitations in synchronization, rendering and masking.

Six kinds of content are not synchronized at all: HTML5 Canvas elements, WebGL content, audio and video elements, Shadow DOM, PDFs rendered with Canvas, and Web Components. A second group is synchronized in part. For drop-down boxes, date pickers and color pickers, only the selected result carries over.

Rendering limits concern how faithfully content appears. High-resolution images may be compressed. When screen sizes differ, CSS media queries may produce differences. Images and fonts served from another origin may not render, because of CORS restrictions, the browser rules on cross-origin resources.

Privacy masking works in the opposite direction, since the developer deliberately hides fields from agents. It is configured through the `piiMask` setting:

```javascript
const settings = {
  piiMask: {
    maskType: "custom_input",           // Mask specific fields
    maskCssSelectors: ".pii-mask, #ssn", // CSS selectors
    maskHTMLAttributes: "data-sensitive=true" // HTML attributes
  }
};
```

Masking covers text nodes, form inputs and select elements. It is unsupported for `<img>` elements and for links.

Images therefore appear under two headings. They may be compressed or, when cross-origin, fail to render, and an `<img>` element cannot be hidden by masking.